`ANTHROPIC_ADMIN_API_KEY` is the variable that the Claude Cookbook's Admin API notebook (published August 26, 2026) checks first when it builds its Python SDK client. Put an Admin API key (`sk-ant-admin01-...`) under that name in a `.env` file next to the notebook and the client uses it. When the variable isn't set, the client falls back to the OAuth profile named in `ANTHROPIC_PROFILE`, which defaults to `admin`.

```python
import os
import anthropic
from dotenv import load_dotenv

load_dotenv()
ADMIN_KEY = os.getenv("ANTHROPIC_ADMIN_API_KEY")
PROFILE = os.getenv("ANTHROPIC_PROFILE", "admin")
if ADMIN_KEY:
    client = anthropic.Anthropic(api_key=ADMIN_KEY)
else:
    client = anthropic.Anthropic(profile=PROFILE)
```